# Upgrade Checklist: From Claude Opus 4.6 or Sonnet 4.6 to the Latest Models

Work through these checks before moving a Claude API application off the 4.6 generation.

**Capabilities.** The latest models are Claude Fable 5.2, Claude Opus 5.6, Claude Sonnet 5.6 and Claude Haiku 5.5. Tool use, multilingual capabilities, text output, and text and image input are supported by all four.

**Token limits.** Each of the four has a context window of 1M tokens. Each can return up to 128K output tokens on the synchronous Messages API.

**Long batch outputs.** Look for the `output-300k-2026-03-24` beta header in your code. On the Message Batches API it allows as many as 300k output tokens for Claude Opus 4.6, Claude Sonnet 4.6, Claude Opus 4.7, Claude Opus 4.8, Claude Opus 5, Claude Sonnet 5, Claude Opus 5.5, Claude Sonnet 5.5 and Claude Haiku 5.5. The supported list does not include Claude Opus 5.6, Claude Sonnet 5.6 or Claude Fable 5.2.

**Thinking configuration.** Search for `budget_tokens`. Paired with `thinking.type` "enabled", it configures extended thinking, the manual mode that is deprecated on Claude Opus 4.6 and Claude Sonnet 4.6. Later models do not accept it, so remove it before switching.

**Knowledge dates.** Claude Opus 5.6 and Claude Sonnet 5.6 have a reliable knowledge cutoff of Oct 2026, meaning their knowledge is most extensive and reliable through that month. For Claude Fable 5.2 and Claude Haiku 5.5 it is Jun 2026. The training data cutoff, which covers the broader range of data used, is the same month as the reliable cutoff for each of these models.

**Data retention.** An organization on zero data retention should read the data retention requirements before adopting Claude Fable 5.2 or Claude Opus 5.6.